**Lab: grow a Managed Agents configuration from its smallest useful form**

In this lab you use the beta `anthropics/anthropic` Terraform provider with a credential that acts in one workspace, such as a plain `ant auth login`.

**Part 1: the sandbox.** Declare an environment with limited networking.

```hcl
resource "anthropic_beta_environment" "dev" {
  name   = "my-dev-env"
  config = { cloud = { networking = { limited = {} } } }
}
```

Leave `limited` empty for now. Put `allowed_hosts`, `allow_package_managers` or `allow_mcp_servers` in it only once the agent's job turns out to need one.

**Part 2: the agent and the outputs.**

```hcl
resource "anthropic_beta_agent" "assistant" {
  name  = "Coding Assistant"
  model = { id = "claude-opus-5-6" }
  tools = [{ agent_toolset_20260401 = {} }]
}

output "agent_id" { value = anthropic_beta_agent.assistant.id }
output "environment_id" { value = anthropic_beta_environment.dev.id }
```

One environment, one agent and two outputs complete the minimal setup. Read the plan before you apply it.

**Part 3: explain the outputs.** After the apply, no session exists. Terraform never creates one. Your application starts sessions, so the configuration has to hand over the IDs a session needs, which is the job of `agent_id` and `environment_id`.

**Part 4: choose an extension.** Pick one of the other Claude Managed Agents types and find its arguments on the Terraform Registry:

- `anthropic_skill` for a skill
- `anthropic_beta_vault` with `anthropic_beta_vault_credential` for a vault and a credential in it
- `anthropic_beta_deployment` for a deployment, the other thing that can start sessions, which it does on its schedule